# Worked example: one account change, two Claude Code errors

Priya moves to another team, and the organization she used before removes her access. She has one Claude Code session hosted by the Claude desktop app, with a live Remote Control connection, and a second session in a terminal.

**Step 1: the desktop session.** Priya signs the desktop app in to a different Claude account. A session hosted by the desktop app or an IDE gets its login token from that app, not from `/login`. When claude.ai rejects the old token, Claude Code requests a new one, and the app replies that it is signed in to another account. Claude Code ends Remote Control and sends the app this line:

```text
Remote Control stopped — the app running this session is now signed in to a different Claude account
```

Her local session keeps running. The ended Remote Control session can't be continued under the new account, so she starts a new Remote Control session under that account. An answer that the app was signed out would also have ended Remote Control.

**Step 2: the terminal session.** Her next request in the terminal fails:

```text
Please run /login · API Error: 401 Invalid authentication credentials
```

`/status` lists only her login, with no API key. She runs `/login` once, since a fresh login replaces a revoked credential, and signs in to the same old account.

**Step 3: the message returns.** The same error for the same login account means that the account or organization is no longer active. Priya checks the account and organization that `/status` reports and sees the old organization. Because she still needs to work there, she asks that organization's admin to restore her access.